**Post-incident review: too many user profiles after a nightly sync (Claude API, Python SDK)**

*Background.* A company runs a tutoring product for schools and also resells Claude API access to software firms. It registers its end customers as user profiles, the Claude API records that tie requests to one customer. Platforms, gateways and resellers do this so that a safety enforcement action can apply to the customer involved and not to the whole organization.

*What happened.* A nightly job walked the accounts table and called `client.user_profiles.create` for every row on every run, discarding the response. The table also held one row per teacher.

*Cause 1: repeated creation.* The job assumed that `POST /v1/user_profiles` could be repeated safely. That call isn't idempotent. Each customer should be registered once, and the `uprof_` ID in the response should be written to that customer's record.

*Cause 2: wrong unit.* A profile stands for a customer. An organization with forty staff members is one customer and gets one profile.

*Cause 3: a blanket `access_type`.* The job sent `"passthrough"` for everyone. That value is for customers that buy API access from you. Schools use the product, so the field should be left out for them and default to `application`.

*Fix.* The job now iterates over customer companies. `customers` and `save` belong to the company's own data layer, and `client` is the Python SDK client.

```python
for customer in customers:
    if customer.profile_id:
        continue
    extra = {"access_type": "passthrough"} if customer.buys_api_access else {}
    profile = client.user_profiles.create(
        name=customer.name,
        external_user_details={"reference_id": customer.id},
        **extra,
    )
    customer.profile_id = profile.id
    save(customer)
```